A business analyst at a shipping firm is asked whether the twenty-year-old pricing engine should be rebuilt as it is or redesigned. Nobody can give her a full account of what it does today.

According to Anthropic's guide "How to prepare for AI-driven code modernization projects" (September 23, 2026), understanding the current system is often a good first step in defining the target, the end state of the modernization. The method is to extract what the old code actually does and create an inventory of current behavior. With that inventory, it becomes easy to decide whether parts should be changed or dropped, and that decision shows whether the project is a transform (a cross-stack rewrite that keeps behavior fixed) or a reimagine (a rebuild with modified behavior). The guide adds that this work often reveals unknown business logic and edge cases.